**Q: We've been saving the names of Anthropic's built-in roles in our own tooling so we can match them later. I figured built-in names are fixed forever. Is that safe with the Terraform provider?**

No, those names can change. In the Anthropic Terraform provider's `anthropic_beta_rbac_role` data source, `display_name` is the name of the RBAC (role-based access control) Role. For a built-in role, meaning one that Anthropic provisions, `display_name` is Anthropic's name for the access that the role grants, and Anthropic may change it. A match on the saved name could then stop working.

To keep a lasting reference to a role, store its `id` instead:

```hcl
data "anthropic_beta_rbac_role" "example" {
  rbac_role_id = var.role_id
}

output "role_reference" {
  value = data.anthropic_beta_rbac_role.example.id
}
```